A nonprofit's only developer sends Claude one unbroken paragraph mixing column names, sample queries and a volunteer's question. She also wants to see the reasoning behind each query, kept apart from the SQL.

The Retrieval Augmented Generation (RAG) prompt in the Claude Cookbook's Text to SQL guide (September 23, 2024), used there with `claude-sonnet-5-5`, separates these parts with XML tags. It combines retrieved columns with few-shot chain-of-thought prompting, meaning worked examples that show reasoning before the answer:

```text
<schema>
Table: employees, Column: salary, Type: REAL
...
</schema>

<examples>
...
</examples>

<query>
What is the average salary of employees in each department?
</query>

Within <thought_process> tags, explain your thought process for creating the SQL query.
Then, within <sql> tags, provide your output SQL query.
```

Inside `<examples>`, each `<example>` holds a `<query>`, a `<thought_process>` and its `<sql>`.